`order=asc` on `https://api.anthropic.com/v1/compliance/activities`, the Compliance API Activity Feed endpoint, returns the oldest activities first, and `created_at.gte` sets the earliest `created_at` to read. This request for Security posture activities combines both with `limit=5000`, using `curl -G` and one `--data-urlencode` per query parameter:

```bash
curl --fail-with-body -sS -G \
  "https://api.anthropic.com/v1/compliance/activities" \
  -H "x-api-key: $ANTHROPIC_COMPLIANCE_ACCESS_KEY" \
  -H "anthropic-version: 2026-10-21" \
  --data-urlencode "activity_types[]=org_security_control_attestation_updated" \
  --data-urlencode "created_at.gte=2026-10-20T00:00:00Z" \
  --data-urlencode "order=asc" \
  --data-urlencode "limit=5000"
```

Results start no earlier than `2026-10-20T00:00:00Z`.